**We have a workspace nobody remembers making. Can the audit data tell me whether a person created it or it just appeared?**

Look up its `platform_workspace_created` activity in the Claude Compliance API feed, which you read with `GET /v1/compliance/activities`. That activity has an optional `source` field. When `source` is `claude_code_sign_in`, the workspace was created automatically because the activity's actor signed in to Claude Code. For any other creation the field is absent, so a missing `source` tells you the workspace did not come from a Claude Code sign-in. The schema also lists `unspecified` as a possible value and allows null, so code that parses the field should accept those too. The `actor` field on the same record identifies who triggered the creation.